Sofia leads a mobile app team and wants everyone who clones the repository to run Claude Code through the company's sandbox script. She commits the script's path to the project's Claude Code settings, and nothing changes.

Project and local settings can't configure the corporate launcher. A file committed to a repository must not be able to put a binary in front of every Claude Code process on the machine. Claude Code therefore ignores `CLAUDE_CODE_PROCESS_WRAPPER` in `.claude/settings.json` or `.claude/settings.local.json`, leaving a warning in the debug log, and it never reads the `processWrapper` key from those files.

Sofia has two working options: each developer sets the variable in the `env` block of `~/.claude/settings.json`, or an administrator deploys it through managed settings. The variable needs Claude Code v2.1.208 or later and is ignored on Windows; the `processWrapper` key needs v2.1.210 or later.